**Q: What does the materiality block in a regulatory-legal practice profile look like?**

The `/regulatory-legal:cold-start-interview` skill in Anthropic's claude-for-legal repository treats this block as the key part of the practice profile, the config it writes after the interview. Its template has three tiers:

```markdown
## Materiality threshold

**Always material (alert immediately):**
- Final rule from [specific regulators]
- Enforcement action in our sector
- Anything mentioning [company name]

**Review-worthy (weekly digest):**
- Proposed rules from watched regulators
- Enforcement action outside sector but related to our practices
- New guidance documents

**FYI (monthly roundup or not at all):**
- Speeches, blog posts, academic commentary
- Settlements with no novel theory
```

Each tier pairs kinds of development with a delivery timing.